`calculatePeakConcurrent`, from the usage-reporting guide in the partner-built Zoom plugin for Claude, finds the peak concurrent attendance of a meeting. Each participant contributes a +1 event at `join_time` and a -1 event at `leave_time`. The function sorts these events by time, keeps a running total and returns the maximum it reaches.

```javascript
function calculatePeakConcurrent(participants) {
  const events = [];
  participants.forEach(p => {
    events.push({ time: new Date(p.join_time), delta: 1 });
    events.push({ time: new Date(p.leave_time), delta: -1 });
  });
  
  events.sort((a, b) => a.time - b.time);
  
  let current = 0;
  let peak = 0;
  events.forEach(e => {
    current += e.delta;
    peak = Math.max(peak, current);
  });
  
  return peak;
}
```